`/subpoena-triage` is a skill in the Litigation Counsel plugin (`litigation-legal`) of Anthropic's GitHub repository anthropics/claude-for-legal. It handles a subpoena that has been served on the company. The skill classifies the subpoena, analyzes its scope, burden and privilege issues, and cross-checks it against the company's portfolio of matters. Its work product has three parts: an objections framework, a compliance plan and a deadline calendar. Like every output of the plugin, the triage is a draft for attorney review, not a legal conclusion.